Explicitly switching thinking off on a retry is compatible with redeeming a Claude API fallback credit token (beta), as long as the refused request never specified thinking. It can't be combined with dropping a setting the fallback model rejects, such as `output_config.task_budget`, under the rule for `server-side-fallback-2026-07-01` tokens. The value to send in the retry's `thinking` field is:

```json
{"type": "disabled"}
```